**Q: I'm starting a driver class for the browser toolset and got stuck on the constructor. What do I hand to `super`, and how do I describe the open tabs?**

In the Anthropic TypeScript SDK, a driver for the beta browser toolset (`browser_toolset_20260801`) extends `BetaAbstractBrowserToolset20260801`. Its constructor spreads the caller's options into `super` and adds `browserState`, a required option that reports the tabs and state changes. Each tab is reported as `{ tab_id, title, url, active }`. `Backend` is your own type for whatever reaches the browser, such as a DevTools client or a hosted browser's API.

```ts
export class MyBrowser extends BetaAbstractBrowserToolset20260801 {
  protected backend: Backend;

  constructor(backend: Backend, options: Omit<BetaBrowserToolsetOptions, 'browserState'>) {
    const tabs = () =>
      backend.tabs().map((t) => ({ tab_id: t.id, title: t.title, url: t.url, active: t.active }));
    super({ ...options, browserState: () => ({ tabs: tabs(), state_changes: backend.drainChanges() }) });
    this.backend = backend;
  }
}
```